Jun is writing the startup routine for an editor plugin and needs a concrete list of folders to search for packaged instructions. He wants a home for his own tool's content without shutting out what users installed through other tools.

For Agent Skills, the open standard of directories containing `SKILL.md`, an agent should consider scanning two directories in each scope. One is the client-specific native location, and the other is the cross-client `.agents/skills/` convention:

```
<project>/.<your-client>/skills/
<project>/.agents/skills/
~/.<your-client>/skills/
~/.agents/skills/
```

The first two paths are project-level, relative to the working directory, and the last two are user-level, relative to the home directory. Jun replaces `<your-client>` with his plugin's own name for the native locations. The `.agents/skills/` paths provide interoperability across clients.